**Q: We're on the Claude Team plan. Can I turn on SCIM so accounts sync from our directory?**

No. SCIM directory sync, which adds and removes users automatically from assignments in your Identity Provider (IdP), is not available for Team plans. It is offered for Claude Enterprise plans and for Claude Console organizations that either have their own parent organization or are joined to an Enterprise parent organization. A Console organization joined to a Team plan's parent organization can't use SCIM either.

On Team, your automated option is Just-in-time (JIT) provisioning, where people assigned to your Anthropic IdP app get an account the first time they log in. JIT is available for Team plans, Enterprise plans and Console organizations alike.